Deciding whether certain console errors in a Zoom Video SDK web app deserve attention comes down to one check: are join calls or media API calls actually failing too? If they are not, the troubleshooting guide in the Zoom plugin for Claude, part of the anthropics/knowledge-work-plugins repository, says to regard the messages as noise. The errors covered by this rule are the repeated cross-origin (CORS) errors to `log-external-gateway.zoom.us`.